A 400 error on a Claude API request that turns thinking off with `thinking: {type: "disabled"}` can mean that the model rejects the setting. The Models API shows that case ahead of time as `supported` being `false`. The flag reads `true` for models that accept the setting, including models with no thinking support. Such a request can still be rejected for a separate reason, one being an effort level not allowed with thinking off. The flag belongs to `thinking.types.disabled` in the model's `capabilities` object.